Three emails previously sent to a supplier are what Claude asks a business owner for when it needs to draft a vendor email and no shared voice profile exists yet. Should the owner decline, the draft is written plain and neutral, with a note that it does not sound like them, and no personality is made up for the vendor relationship. When the profile does exist, the email follows it and reads in the owner's voice. These instructions belong to inventory-planner, a skill in Anthropic's small-business plugin.